Answer accuracy, resolution rates, customer satisfaction and response quality are the measures Intercom examines when it evaluates an AI model, and every candidate must also show consistent, high-quality responses at scale. Anthropic's case study on Intercom, whose Fin agent runs on Claude, describes this process. No change skips rigorous testing against the production baseline, whether it is a minor tweak or a major update, according to Intercom Staff Machine Learning Scientist Pedro Tabacof.